An organization that wants its Claude Code settings applied in cloud sessions has a route that doesn't depend on the repository or on anyone's device: at startup, the cloud session retrieves the organization's settings from Anthropic's servers. These are called server-managed settings. Plan around two gaps in coverage. Claude Tag sessions don't get them, and neither do sessions on a self-hosted runner that uses Amazon Bedrock or Google Cloud's Agent Platform.